**`hostContext.toolInfo` in an MCP App widget**

`hostContext.toolInfo` supplies an MCP App widget with its instance ID. Claude mounts a separate iframe for each call of a widget's tool, and the supersession pattern lets older copies disable themselves. For that election, a widget takes two values from the host: the ID from `toolInfo`, and the server-minted election key from the `toolresult` event. With the TypeScript package `@modelcontextprotocol/ext-apps`, the ID is read once `connect()` has resolved, and a random UUID stands in when it is missing.

```ts
await app.connect();
const hostContext = app.getHostContext();
const instanceId = hostContext?.toolInfo?.id ?? crypto.randomUUID();
```